Priya maintains a thin HTTP wrapper that her agency uses for every call to the Claude API. She is adding a function that removes a Skill, and she needs to decide which request headers the function should expose as arguments and whether callers must always fill them in.

For the Delete Skill endpoint, `DELETE /v1/skills/{skill_id}`, the Claude API lists two headers, and both are optional strings: `anthropic-version` and `anthropic-workspace-id`. Priya can therefore model each one as an optional string argument and attach it to the request only when a caller supplies a value. A version header is written as `anthropic-version: 2026-10-21`. The workspace header appears, for example, in the request for Claude Platform on AWS, as `anthropic-workspace-id: $ANTHROPIC_AWS_WORKSPACE_ID`. Authentication is sent in addition to these two, such as `Authorization: Bearer $ANTHROPIC_API_KEY` on `api.anthropic.com`.